# How to invite a user to an organization with the Claude API

The Claude API adds people to an organization through Create Invite, a beta organization endpoint at `POST /v1/organizations/invites`. It invites one user, identified by email address, to join the organization.

**1. Prepare the body.** Two parameters are required. `email` is a string in email format that holds the user's address, and `role` is the role that the invited user will have. A third parameter, the `rbac_group_ids` array, is optional. The `anthropic-version` header is optional as well.

**2. Send the request.** This curl command invites `user@example.com` with the `user` role:

```bash
curl https://api.anthropic.com/v1/organizations/invites \
    -H 'Content-Type: application/json' \
    -H 'anthropic-version: 2026-10-21' \
    -H "Authorization: Bearer $ANTHROPIC_API_KEY" \
    -d '{
          "email": "user@example.com",
          "role": "user"
        }'
```

**3. Read the response.** A successful call returns HTTP 200 with a `BetaOrganizationInvite` object. Its `type` is always `"invite"`, and its `id` identifies the invite with a value such as `invite_015gWxCN9Hfg2QhZwTK7Mdeu`. The remaining fields are `email`, `role`, `status`, `invited_at`, `expires_at`, `accepted_at`, `created_by` and `rbac_group_ids`.

**4. Check the status.** The `status` field says where the invite stands, and it takes exactly one of four values: `"pending"`, `"accepted"`, `"expired"` or `"deleted"`. Code that branches on `status` should have a case for each of the four.